"I ticked this box last month. Is the Console forgetting?" writes an admin at a catering company, who is setting up another workspace, this time for a menu-costing helper. A mandatory checkbox about health information has shown up again.

The repetition is intended. On Claude Models on Google Cloud (Anthropic managed), some organizations that already have access to Enterprise Frontier Safeguards (EFS, in beta) get one additional step. It applies when the organization has both a Legacy Zero Data Retention (ZDR) arrangement and a Business Associate Agreement (BAA) with Anthropic, as this company does.

In that case the Claude Console presents a required checkbox about protected health information (PHI) every time EFS is turned on for a workspace. EFS isn't covered under a BAA, and PHI must not be sent to a workspace that uses it.